After updating Claude Code, Hana noticed that isolated shell commands in her mobile app project began asking for approval. She hadn't edited any settings, and the same commands used to run silently.

The default of `sandbox.autoAllowBashIfSandboxed` explains the change. Before v2.1.324 the default was `true`, which let most sandboxed Bash commands run without a prompt. From v2.1.324 on, the default is `false`. With `false`, sandboxed commands go through the regular permission flow, so Hana's allow rules and her permission mode decide whether she is asked. The **Mode** tab of the `/sandbox` panel calls this regular permissions mode.

She can keep the new behavior and add allow rules for the commands she trusts, or set the key explicitly:

```json
{
  "sandbox": {
    "enabled": true,
    "autoAllowBashIfSandboxed": true
  }
}
```

In v2.1.345 and later, `true` doesn't approve commands in auto mode.